**The print calls out datums B and C but never shows which surfaces they are. How does the claude-for-manufacturing geometry estimate deal with that?**

It assigns them from the dimension scheme and labels them as an inference. Each datum in the geometry estimate contract has a `label` (A, B, C), a `feature`, a `basis` and a `source_ref`. The required `basis` is `stated` when the drawing identifies the datum feature, and `inferred` when the drawing references the datum without identifying its feature. Your B and C would be `inferred`. Every `inferred` datum is shown at Gate 3, the point where the estimator confirms or declines the draft estimate.